# Timeline: Claude Code from 2.1.353 to 2.1.358

This timeline follows selected changes across six consecutive versions of Claude Code, Anthropic's agentic coding tool.

**2.1.353.** `SubagentStop` hooks were allowed to block structured output or read it in `last_assistant_message`. That ability lasted one version.

**2.1.354.** This release added Claude Opus 5.6 (`claude-opus-5-6`) and Claude Sonnet 5.6 (`claude-sonnet-5-6`), which became the default Opus and Sonnet on most plans and providers. Other changes in the same version included these:

- The `SubagentStop` change from 2.1.353 was reverted. Anthropic's changelog says to use a `PreToolUse` hook on `StructuredOutput` instead.
- The `/goal` command doubled its limit from 4,000 to 8,000 characters. Claude stops sooner once the goal is met, and it says when only a limit such as "or stop after 20 turns" ended the goal.
- `/doctor prompt-audit` was improved to check saved memories and to find writing-style rules that make Claude's writing worse. The changelog gives "sacrifice grammar" as an example of such a rule.

**2.1.355, 2.1.356 and 2.1.357.** Each of these three versions was listed only as "Bug fixes and reliability improvements".

**2.1.358.** One change was recorded, and it applies to Windows. Auto mode was improved for an `rm` in Git Bash whose target isn't written out, as in this command:

```bash
cd out && rm -rf *
```

From 2.1.358, auto mode checks such a command instead of asking or refusing.